# Decision guide: credential kinds for AWS and Microsoft providers in the Enterprise Admin Console

In a Claude Desktop 3P deployment managed through the Enterprise Admin Console, signing in to Claude doesn't authenticate a user to the inference provider. That step is set in **Credential kind** on the **Connection** page. Prefer an interactive sign-in whenever the provider has one, since you then have no shared credential to hand out or rotate.

**Do you use Amazon Bedrock with IAM Identity Center, or Claude Platform on AWS?** Pick **Interactive sign-in**. Claude Platform on AWS signs in through IAM Identity Center too, and both take the same four fields: **AWS SSO start URL**, **AWS SSO region**, **AWS SSO account ID**, and **AWS SSO role name**.

**Do you use Microsoft Foundry?** Pick **Interactive sign-in**, and fill in **Entra ID tenant ID** and **Entra ID client ID**. **Entra ID sign-in flow** is optional.

**Do you use Bedrock Mantle?** The recommended kind is **Helper script**. Enter the path of a script that prints the bearer token.

**Does none of these match?** Depending on the provider, three more kinds can be available:

* **Identity provider sign-in (OIDC)** suits cases such as Amazon Bedrock behind an authenticating proxy.
* **Cloud vendor profile** uses an AWS profile or Google Cloud credentials file that you deploy to each device.
* **Helper script** covers a credential that comes from a tool on the device. The console keeps only the path, so the script itself has to be installed on the device, where it runs under the user's operating-system account.